**Q: I've built fan-out systems before, and I assume multiagent orchestration in Claude Managed Agents is fire-and-forget: the lead agent hands off tasks and can't talk to the workers again until the end. True?**

A: No, the lead agent can check back in with other agents mid-workflow. That is possible because events are persistent and every agent remembers what it has done. The specialists, meaning the agents that receive pieces of the job from the lead agent, work in parallel on a shared filesystem and contribute to the lead agent's overall context. You can also trace every step in the Claude Console, which shows which agent did what, in what order, and why.